**Tool runner missing after moving PHP code to Bedrock**

*My code calls `$client->beta->messages->toolRunner()` happily with the normal Anthropic PHP client. I swapped in `MantleClient` for Bedrock and `->beta` isn't there. Did I break my install?*

Your install is fine. Through at least version 1.22.0 of the Anthropic PHP SDK, two clients have no `->beta` at all: `MantleClient` for Amazon Bedrock and `Foundry\Client` for Microsoft Foundry. Since the beta tool runner hangs off `->beta`, you can't call it from either one, so write the manual tool loop instead.

Those same two clients also don't accept `StructuredOutputModel` classes, the SDK's structured output helpers. If your code depends on them, pass a raw schema for structured output when running on Bedrock or Foundry.